**Q: One of my custom tools writes to a database, so I really don't want to run or answer the same call twice. How do people guard against that in a Claude Managed Agents event loop?**

Track what you have answered. The Python `run_gate_loop` function in the Claude Cookbook's MongoDB Atlas fraud-review example keeps a `responded` set of event IDs beside `pending`, its dict of `agent.custom_tool_use` events. When the session idles with `requires_action`, the loop walks `stop_reason.event_ids` (held in `stop` below) and skips IDs that were already answered or are not in `pending`:

```python
for event_id in stop.event_ids or []:
    if event_id in responded:
        continue
    call = pending.get(event_id)
    if call is None:
        continue
    result = handlers[call.name](call.input)  # simplified dispatch
    responded.add(event_id)
    send(event_id, result)
```

`send` posts the `user.custom_tool_result` event. Each custom-tool call gets exactly one result.